# Comparing the two conversational handlers in the Zoom Team Chat chatbot example

The sample chatbot in the Zoom plugin's team-chat skill (`partner-built/zoom-plugin` in the GitHub repository anthropics/knowledge-work-plugins) has two functions in `routes/webhook.js` that talk back to users. One handles typed input and the other handles clicks.

| | `handleBotNotification` | `handleButtonClick` |
|---|---|---|
| Zoom event | `bot_notification` | `interactive_message_actions` |
| Trigger | Slash command or direct message | Button click |
| Payload fields | `toJid`, `cmd`, `accountId`, `userName` | `actionItem`, `toJid`, `accountId`, `userName` |
| What decides the reply | `cmd`, the text the user sent | `actionItem.value`, in a `switch` |
| Unrecognized input | Echoes the text | Sends an "Unknown action" message |

Three payload fields are shared. Both functions pass `toJid` and `accountId` to the helper that sends the chat reply, and both write `userName` to the console log. The remaining field separates them: a notification brings the user's words in `cmd`, while a click brings an `actionItem` object whose `value` identifies the choice.

Timing works the same way in each. The function acknowledges Zoom before doing any work, then carries out the command or click asynchronously:

```javascript
// Respond immediately
res.status(200).json({ success: true });
```

The processing that follows is wrapped in its own try/catch. Because the 200 response has already gone out, a failure at that stage is only logged, with `console.error('Error processing command:', error)` in the notification handler and `console.error('Error processing button click:', error)` in the click handler. The HTTP response that Zoom received does not change.